Showing a quote is not the last thing Claude does in an ideal car insurance support chat. Follow-up questions get answered as they come up, the customer is pointed toward the next steps in the insurance process, and Claude brings the conversation to a close. The quote itself reaches the customer as a natural reply that Claude composes from returned data. In Anthropic's example, that data is the response from the quote generation API tool.